Customers of a bike rental service say that the support agent's tone shifted sometime last month. The developer has been logging configuration edits by hand in a spreadsheet, but teammates forget to fill it in, so it can't show when changes happened.

Claude Managed Agents (beta) keeps that record itself. An agent is a versioned configuration, and an update that changes it generates a new version. Listing versions returns the full history, which shows how the agent has changed over time. The results are paginated, and the SDK can fetch every page. In Python, a plain loop covers the whole history:

```python
for version in client.beta.agents.versions.list(agent.id):
    print(version.version, version.updated_at.isoformat())
```

Each line gives a version number and its `updated_at` timestamp, which the developer can compare with the dates of the customer comments.